Anthropic's guide "Building AI agents for the enterprise," introduced on April 30, 2026, addresses something it calls the "agentic thinking divide" and explains how to overcome it. Alongside that topic, the guide takes up the difference in outcomes between AI deployments, setting out why some of them compound while others stall.